An engineering manager wants a clause that stops a consulting vendor from recruiting his staff. The draft services agreement is governed by California law, and he asks legal whether the clause would work.

When Claude reviews a vendor agreement with the commercial-legal plugin from Anthropic's claude-for-legal repository, the vendor-agreement-review skill directs it to run a jurisdiction delta check, which compares the contract's governing law with places where enforceability diverges. The skill lists non-solicits and non-competes as:

- unenforceable in California (Bus. & Prof. Code §16600)
- restricted in many EU jurisdictions
- enforceable with limitations elsewhere

The skill marks this entry `[jurisdiction — verify]`, so it is a point to confirm. If the team's playbook of standard positions prefers such a clause and the governing law undercuts it, Claude is told to flag the conflict. A lawyer then reviews, verifies and decides.